**The structure-first prompt in AI Fluency for Scientists (beta)**

AI Fluency for Scientists (beta), a Claude Academy course, suggests beginning a memo with its structure instead of a draft. After describing the memo and its reader to Claude, the writer adds:

```
Don't draft it. First ask me up to three questions about what I want to say, one at a time. Then propose two different structures, each as a short outline, and tell me what each one emphasizes.
```

The writer answers the questions, picks the outline that fits, and tells Claude what to change in it.